Idle cleanup, even when turned off, does not save newer workspaces in a self-hosted Claude Managed Agents database restore. The restore step that starts the sandboxes permanently deletes the `/workspace` files of every session created since the backup, whichever way idle cleanup is set. To keep any of those files, save them to a `.tar` file for each session before you reach that step.